**My MCP server's skills just aren't showing up in Claude Code and I have no idea where to begin. Help?**

Three checks come first when skills from an MCP (Model Context Protocol) server are missing: whether your setup is a supported one, whether approval is in place, and what the debug log reports. This command gives you that log:

```
claude --debug=mcp
```

Next, run `/status` inside Claude Code and look for a **Features** row. If that row names a variable, `DISABLE_TELEMETRY` for example, unset the variable so that feature flag fetching turns on. Restart Claude Code after unsetting it.